`science_daily_active_user_count`, `science_weekly_active_user_count` and `science_monthly_active_user_count` report Claude Science usage in the Claude API's Get Activity Summaries response (`GET /v1/organizations/analytics/summaries`). They give the number of users with Claude Science activity on the requested day, in a 7-day rolling window and in a 30-day rolling window, in that order. While the per-product breakdown is not enabled for the organization, the response omits them. The endpoint is for Claude Enterprise organizations and takes a key with the `read:analytics` scope.